Proxies can interfere with model calls in two ways after a self-hosted Claude Managed Agents upgrade from 0.16.0 or earlier: by adding something or by filtering something out. The addition to stop is `cache_control`. For filtering of requests to the Claude API, two items need to get through, the `anthropic-beta` header and the `thinking.block_binding` field. Operators who can't open the filter for them have one fallback, which is turning off earlier thinking.